Dictation in Claude for iOS and Android converts what a user says into written words, so the message that reaches Claude is a text prompt. Once dictated, the prompt shows up automatically as text in the chat window. Claude answers in text format as well, so only the input side of the exchange involves speech.